An engineer at a logistics firm inherits a Zoom integration from a colleague who left no notes. Before touching anything, she needs to know what kind of app she is looking at.

That is the first step of the Rivet SDK 5-Minute Preflight Runbook in the partner-built Zoom plugin (Anthropic's `anthropics/knowledge-work-plugins` repository), titled "Confirm Integration Surface." It asks for three confirmations.

First, the app should be a server-side Node.js integration using `@zoom/rivet`. Second, she should establish the module boundaries, meaning which Rivet modules are involved: Chatbot, Team Chat, Meetings, Phone, Accounts, Users or Video SDK. Third, she should determine whether the app needs event receiver mode (taking in webhook events), API-only mode (just making calls), or both.

These answers feed the runbook's later steps. For example, `webhooksSecretToken` is required for receiver flows.